**Design review: a help-center assistant meant to be non-promptable**

A team submitted a design for a help-center assistant built on the Claude API. They want it classified as non-promptable, a classification that requires limits enforced by the product. The reviewer's comments follow.

**"The system prompt tells Claude to discuss only our product."** Keep that prompt, since it helps. It is not sufficient, though. The product itself must restrict customer input, customer-visible output, or both, and the design does not yet do that reliably.

**"Responses use structured outputs, with a schema whose main field holds any answer text."** Structured outputs constrain a response to a schema, but this field is open text, and an open text field does not count as a limit. Claude's free-form writing still passes to the customer.

**"We need full-sentence answers."** In that case, restrict Claude to answering from your own help articles. Use citations, which link statements to the supplied content, to verify every reply against those articles before it is shown.

**"We will add citations to the existing request."** That request already uses structured outputs, and the two features cannot be combined in one request. For sentence replies, remove structured outputs from the request and rely on the citation check.

**"Advanced users get an optional custom instructions box."** Remove it. Your team has to author all instructions. Letting end customers add custom instructions, edit the system prompt or pick Claude's tools is ruled out even when it is optional.

The reviewer returned the design for revision on the last four points.